Input to a Claude Code print-mode run (`claude -p`) can come in one of two formats: `text` or `stream-json`. Choosing between them is the job of the CLI flag `--input-format`, while the format of the output has its own flag, `--output-format`. A run that uses `stream-json` in both directions is started like this:

```bash
claude -p --input-format stream-json --output-format stream-json --verbose
```